**We'll have some workspaces on EFS and others on Anthropic's default storage. Can we encrypt with our own key in both setups?**

Yes. A customer-managed key is one you hold in your own key management service, and Claude Platform lets you encrypt data with it in either arrangement. With Enterprise Frontier Safeguards (EFS, in beta), where Sealed Safety Data goes to your own bucket, your key is the recommended choice and an Anthropic-managed key is the alternative. On Anthropic-managed storage, the customer-managed key is offered through Enterprise Data Controls, and using it can turn on Access Transparency. With EFS, keep in mind that your team can't read Sealed Safety Data even in your own bucket, because it's encrypted in Anthropic's format.